**`Task Progress:` blocks in `SKILL.md`**

A `Task Progress:` block is a progress checklist that the author of an Agent Skill writes inside a code block in `SKILL.md`, the Skill's main instruction file. It suits workflows that are particularly complex. Claude copies the block into its response and checks items off as the work advances, which gives Claude and the developer one shared record of how far a multistep task has come. The heading text can vary; `Research Progress:` does the same job.

```
Task Progress:
- [ ] Step 1: Analyze the form (run analyze_form.py)
- [ ] Step 2: Create field mapping (edit fields.json)
- [ ] Step 3: Validate mapping (run validate_fields.py)
```